Listing a Safety Case, answering it, and reading its flagged messages rely on different permissions in the beta Safety Cases API on Claude Platform. The flagged message calls for an access token, since Safety Cases and Safety Notices carry no prompt or response text. Replying to a case falls under `write:compliance_review_cases`, while listing and reading cases and notices falls under `read:compliance_review_cases`. Nobody selects those two scopes; a Console Admin API key with Safety Cases API access receives both on its own.